Sofia wants to measure how much of an API her client's tests actually cover, but her consultancy moves between repositories, and each has different code-mapping tools installed, sometimes none. The pact-coverage agent in the Swagger Contract Testing plugin, available in the Claude marketplace, runs Pact consumer coverage without depending on one particular tool. It uses any available code-intelligence or knowledge-graph tool, with examples including ripwire, codebase-memory-mcp, repowise, graphify and Aider repo-map. It can also work with plain Read/Grep/Glob. For Sofia, a project that has graphify or ripwire lets the agent use it, and a project with none of those tools can still be handled through Read, Grep and Glob.